**How do I give the SDK my Bedrock bearer token?**

*I've generated an Amazon Bedrock API key and I'm calling Claude in Amazon Bedrock with Anthropic's client SDK. Where does the key go?*

Put it in the `AWS_BEARER_TOKEN_BEDROCK` environment variable. In a shell, that looks like this:

```bash
export AWS_BEARER_TOKEN_BEDROCK="<token>"
```

Replace `<token>` with your key. "Amazon Bedrock API key" is AWS's name for a bearer token, a credential that lets you call the `bedrock-mantle` endpoint without signing requests with AWS credentials. The environment variable is how you supply it when using the SDK, whereas direct HTTP requests carry it in a header. Confirm too that the IAM identity behind the token has `bedrock-mantle:CallWithBearerToken` and `bedrock-mantle:CreateInference`.